**Q: My workflow with Claude Fable 5.2 is to plan interactively, then let it run on its own for a long stretch. Can I turn up the thinking for the second half without losing the prompt cache?**

Yes, with per-message effort. This beta feature changes the effort level inside a conversation and keeps the prompt cache intact. It uses the `mid-conversation-output-config-2026-07-01` header, and you should confirm that your platform offers it.

For your case, plan and iterate at `medium`, then raise effort when the long, unattended part begins. You don't have to restate the level on each turn, because a change stays in effect until another change replaces it. If you return to quick interactive work afterward, make a second change to bring effort back down.